**Which model actually wrote my streamed response after a fallback?**

*I read the model name from `message_start`, as I always have. With Claude API server-side fallback enabled, it sometimes looks wrong.*

`message_start` can't reflect a switch that happens after it was sent. Server-side fallback (beta `server-side-fallback-2026-07-01`) retries a refused request on another model, and that can occur partway through a stream. By then the `message_start` event has gone out with the name of the model you requested.

For the answering model, use the `fallback` blocks in the stream. Take the last one and read its `to.model` value, which names the model the request ended up on.